**Incoming rule or outgoing rule: mapping to Anthropic's lists**

A rule governing traffic that leaves your network for claude.ai, Claude Console or the Claude API needs the addresses Anthropic receives connections on, and Anthropic calls those inbound. A rule governing traffic that enters your network from Anthropic, such as a request to an MCP server you run, needs the addresses Anthropic sends from, which it calls outbound. The names look reversed from your firewall because they follow Anthropic's perspective.